**Claude Console management of organization webhooks**

The Claude Console can stand in for the Admin API when you manage organization webhook endpoints (Claude API, beta) for two event groups: encryption key events and customer-owned storage events. You need the `admin` organization role. Open the Webhooks page at platform.claude.com/settings/webhooks and select the **Organization** tab. The signing secret, which your receiver uses to verify deliveries, is displayed a single time: when you create the endpoint or when you replace its secret.